# Walkthrough: getting through a slow installer wizard

In this hypothetical run, Claude Opus 5.5 installs a desktop application through the Claude API's computer use toolset, `computer_toolset_20260801`. Each line shows a member tool's name and its `input`.

```text
wait              {"duration": 20}
type              {"text": "Reporting Tools"}
key               {"text": "Tab", "repeat": 4}
key               {"text": "Return"}
left_click_drag   {"start_coordinate": [200, 300], "coordinate": [600, 300]}
```

**Waiting for the window.** The installer is slow to load, so `wait` pauses 20 seconds before the next action. Its `duration` can go up to 300 seconds, the same ceiling that applies to `hold_key`.

**Naming the folder.** `type` enters its `text` literally at whatever has keyboard focus. Sending `"Return"` through `type` would spell out six letters.

**Reaching the language dropdown.** Earlier attempts to operate this dropdown with mouse movements failed. Dropdowns and scrollbars can be tricky that way, so the developer followed the recommended workaround and prompted the model to use keyboard shortcuts. For `key`, `text` is a key name or a `+`-joined combination such as `"ctrl+s"` or `"alt+Tab"`. `repeat` presses it several times, from 1 to 100, and defaults to 1, which is why the `"Return"` call leaves it out. `hold_key` reads `text` the same way but keeps the key down for its `duration` instead of pressing it.

**Setting the cache slider.** `left_click_drag` handles a straight drag in one call: press at `start_coordinate`, drag to `coordinate`, release. It also accepts modifier keys in an optional `text`. A drag that this member can't express would use `left_mouse_down` and `left_mouse_up` instead.